**Does `connect` pick a session for me?**

*Beginner question. I have several Claude Managed Agents sessions. How does `ant beta:sessions connect` know which one I mean?*

You tell it by passing the session's ID as the argument, and the session must be one in your workspace. An ID looks like `sesn_011CZkZAtmR3yMPDzynEDxu7`. There are three places to copy it from: the response you got when the session was created, the Claude Console, or the output of `ant beta:sessions list`. From a shell, listing and then connecting looks like this:

```bash
ant beta:sessions list
ant beta:sessions connect sesn_011CZkZAtmR3yMPDzynEDxu7
```

Swap in the ID of the session you want. The `connect` command is available in `ant` CLI version 1.32.0 or later.